# Worked example: from a spoken request to a red alert

A user of the email-agent demo (anthropics/claude-agent-sdk-demos repository) tells the agent: "Let me know immediately when boss sends urgent emails". In the demo's listeners design, the agent meets that request by creating a listener, a TypeScript file that reacts to an email event. It uses the Write tool to place the file in `agent/custom_scripts/listeners/`, here as `boss-urgent.ts`, exporting `config` and `handler`.

```typescript
import type { ListenerConfig, Email, ListenerContext } from "../types";

export const config: ListenerConfig = {
  id: "boss_urgent",
  name: "Boss Urgent Watcher",
  enabled: true,
  event: "email_received"
};

export async function handler(email: Email, context: ListenerContext): Promise<void> {
  if (!email.from.includes("boss@company.com")) return;

  const subject = email.subject.toLowerCase();
  if (!subject.includes("urgent") && !subject.includes("asap")) return;

  await context.notify(`Urgent from boss: ${email.subject}`, {
    priority: "high"
  });

  await context.starEmail(email.messageId);
}
```

Once the file exists, the backend's file watcher notices it. `ListenersManager`, the class that loads and runs listeners, loads the new one, and it becomes registered for `email_received`. The handler then waits for the next email sync, which triggers it with the event data and a context object.

Suppose that sync brings an email from boss@company.com with the subject "ASAP: budget review". The sender check passes, and the lowercased subject contains "asap", so the second check passes too. The handler raises a high-priority notification reading "Urgent from boss: ASAP: budget review" and stars the email.

On the frontend, the `ListenerNotification` component in `client/components/ListenerNotification.tsx` renders the result. It shows the listener name "Boss Urgent Watcher", the message, and the timestamp as local time. The card is red because the priority is high. A normal notification would be blue and a low one gray.